A legal research startup prototyped with the Messages API, sending a list of court and publisher sites alongside every request. The list has grown to 90 sites, and the developer is now moving the product to Claude Managed Agents (beta header `managed-agents-2026-04-01`).

The field names carry over, but their location changes. In the Messages API, `allowed_domains` or `blocked_domains` is set on the `web_search` or `web_fetch` tool within the request. In Managed Agents, those same fields belong on the agent toolset, inside the `configs` entry for the web tool in question.

A size limit also matters here: a Managed Agents domain list holds at most 64 domains, so the 90 sites cannot be pasted in unchanged. Because a tool's domain entry covers its subdomains, the developer can shorten the list by replacing several hosts under one parent domain with that parent.